**How can I check numbers like "no history found" in a Claude for Manufacturing diagnosis?**

Look at the figures block. The breakdown-diagnosis skill in Anthropic's Claude for Manufacturing plugin requires this block whenever the output states a count, a duration, a ratio or an absence. Every record count, every "N of M notes were usable" and every "no history found" appears there with the query behind it, and the prose quotes the block. Absences have their own wording rule. When a document search turns up nothing, the skill has Claude report it as "not found by search," never as "does not exist." The rules are in the plugin's `shared/computed-figures.md`.